A dual-region or multi-region location won't work for a Google Cloud Storage bucket used as customer-owned storage under Enterprise Frontier Safeguards (beta). The bucket needs a single region from the list that **Connect storage** displays in the Claude Console, and `us-east5` is one of them. That choice is sent to the Admin API as `region` inside `provider_config` when you register the bucket. The registration error code that points to a bad location is `unsupported_region`, and its fix is picking a listed region.